A type checker needs a `cast` when a platform client class such as `AsyncAnthropicFoundry` is handed to an agent in anthropics/commerce-agents, although every async client from the `anthropic` package works there. The cause is the parameter's annotation, which is `AsyncAnthropic`. Whatever object is supplied then serves the analysis delegate through `messages.create`, memory extraction, and the turn loop, which uses `beta.messages.stream` if server-side clearing is enabled and `messages.stream` otherwise. The parameter in question is `client` on `ShoppingAgent` and `MerchantAgent`.